# Worked example: migrating a Vuetify v3 project with Vuetify MCP

A developer has a Vuetify v3 application and asks an AI agent to help move it to v4. Migrating a v3 project is one of the uses that the Claude marketplace listing for Vuetify MCP names. The listing recommends this Model Context Protocol (MCP) server whenever an agent needs current Vuetify APIs rather than training-cutoff guesses. One possible sequence follows.

**Step 1: Connect.** The agent's MCP client points at the hosted endpoint, `https://mcp.vuetifyjs.com/mcp`, which is served over streamable HTTP.

**Step 2: Read the upgrade material.** Two tools exist for upgrading. The agent calls `get_upgrade_guide` for the guidance and `get_v4_breaking_changes` for the breaking changes in v4.

**Step 3: Check individual APIs.** Suppose the application uses VBtn. Looking up VBtn props is another use that the listing mentions, and `get_component_api_by_version` is the tool for component APIs. For directives, the counterpart is `get_directive_api_by_version`.

**Step 4: Fill in the background.** The agent can consult `get_release_notes_by_version` for release notes and `get_frequently_asked_questions` for the FAQs. Feature documentation comes from `get_feature_guides` and `get_feature_guide`, and `get_exposed_exports` belongs to the same set of documentation tools.

**A variation.** Had the developer wanted a fresh start, the agent could have called `get_installation_guide`, which matches the listing's example of installing a Vite/Nuxt app the documented way. The listing's remaining example is pulling a selection or form primitive from v0 (Vuetify0, headless) before inventing one.